A limit missing from a Claude workspace's rate limit response may simply be one that the workspace inherits from its organization. The Rate Limits API, an Admin API feature, leaves inherited values out of the workspace endpoint's default response and lists only the overrides stored on the workspace. Seeing the inherited values as well, each labeled with a `source` of `{"type": "organization"}`, takes one added parameter on the request to the workspace endpoint: `include_inherited=true`.